At Acme, a Node.js developer named Bilal launches many agents on different machines to sort incoming bug reports. All get the same instructions, and he wants them to reuse one cached system prompt.

In the TypeScript Claude Agent SDK (`@anthropic-ai/claude-agent-sdk` v0.2.98 or later), he uses the `claude_code` preset, the Claude Code CLI's system prompt, and pairs a shared `append` block with `excludeDynamicSections`:

```typescript
import { query } from "@anthropic-ai/claude-agent-sdk";

for await (const message of query({
  prompt: "Triage the open issues in this repo",
  options: {
    systemPrompt: {
      type: "preset",
      preset: "claude_code",
      append: "You operate Acme's internal triage workflow. Label issues by component and severity.",
      excludeDynamicSections: true
    }
  }
})) {
  // ...
}
```

The option moves per-user context, at least the auto memory location, into the first user message. Only the static preset and the `append` text remain, so the fleet shares a cache entry. Claude may follow its auto memory guidance less consistently as a result.